An eligible customer on an Enterprise or API account type who wants access to Anthropic's Security-department offering of September 1, 2026 starts by filling in the request form found in the announcement. Those two account types and that department are the ones the Claude changelog listed for the entry. The offering the form requests is Enterprise Frontier Safeguards, known as EFS.